**I thought Claude Academy's AI Fluency material was a single general course. Our studio has people who ship products, illustrators and one researcher. Is there anything closer to their jobs?**

There are profession-specific courses that match all three groups. For the people who ship products, "AI Fluency for builders" (9 lessons, 1 quiz, 3 hours) centers on owning the full arc from problem to shipped solution. Your illustrators fit "AI Fluency for creative work" (8 lessons, 1 quiz, 5 hours), which is about making intentional, analysis-driven decisions on AI use in creative practice while protecting what makes the work theirs. If your researcher is a scientist, look at "AI Fluency for Scientists (beta)", a structured program of 40 lessons over 3 hours. That last course is in beta.